**Q: I came across the abbreviation EFS in Anthropic's re:Invent news about AWS. What is it, and what problem is it supposed to solve?**

EFS stands for Enterprise Frontier Safeguards. Anthropic says it provides "state-of-the-art detection of sophisticated misuse" while remaining compatible with zero data retention (ZDR). It was developed with more than 100 customers and with cloud partners, including AWS.

The problem it addresses, according to Anthropic, is one faced by many customers in regulated industries like financial services and healthcare. They need to prevent misuse of AI without giving up control over where their data is stored or who has access to it.